The owner of a bowling alley wants a chat assistant on claude-opus-5-6 to hold lanes, and the freelance developer needs a short recipe for getting arguments that the booking code can trust. Strict tool use on the Claude API takes three steps.

First, describe the arguments in a JSON schema placed in the tool's `input_schema`; it uses standard JSON Schema format with some limitations. Second, set `"strict": true` on the tool definition (`True` in Python):

```python
{
    "name": "hold_lane",
    "description": "Hold a bowling lane for a group",
    "strict": True,
    "input_schema": {
        "type": "object",
        "properties": {"group_name": {"type": "string"}},
        "required": ["group_name"],
        "additionalProperties": False,
    },
}
```

Third, handle the tool calls. When the stop reason is `tool_use`, the `input` field of the `tool_use` block strictly follows the schema and the `name` is valid, so the booking code can act on it.